**A colleague said the bots you make with the Landbot plugin from the Claude Marketplace only run on websites and just answer support questions. We were hoping for WhatsApp and some sales work too. Is she right?**

She is mistaken on both points, going by the plugin's Claude Marketplace listing. The listing names two places where the AI agents and chatbots work: your own site and WhatsApp. It also names three jobs for them: qualifying leads, booking meetings and answering customer questions. Customer questions are therefore one use of three, and lead qualification and meeting booking are the parts that relate to your sales work. The plugin is made by Landbot, and you build and publish these agents and chatbots in Landbot from your coding agent.